**We're tempted to jump into a quite different market right after launch. What's the risk, according to Anthropic's Founder's Playbook?**

Anthropic's Founder's Playbook warns that your initial traction is real but specific to your early audience. Moving too early into a market that differs meaningfully from the original one brings new user behaviors, compliance requirements, payment infrastructure and baseline expectations that the product wasn't designed around. With that many new variables at once, you lose the ability to read your own data clearly. There is a second risk as well: you may neglect the original user base while pursuing an audience that is new and unproven.